**Can I tell Claude Code which Bedrock inference profile prefix to use, say `jp` or `au`, instead of the one it picks from my region?**

Set `ANTHROPIC_BEDROCK_REGION_PREFIX`. It chooses the cross-region inference profile prefix that Claude Code tries first on Amazon Bedrock, and it accepts `us`, `eu`, `apac`, `jp`, `au`, or `global`.

```bash
export ANTHROPIC_BEDROCK_REGION_PREFIX=jp
```

The value is a preference rather than a guarantee, and Claude Code ignores it in two situations. In AWS GovCloud regions it always uses `us-gov.`, the only prefix that routes within the GovCloud partition. If the value isn't one of the six valid ones, Claude Code falls back to the preferred prefix derived from your AWS region.